A person reading code and a test suite running offline are two ways to check an app. A third is an AI agent confirming each piece while the app runs, and Anthropic's anthropics/cwc-workshops repository contains a small Vite + React todo app built to make that kind of check trivial. The app is called Verifiable React. It forms the third phase of the "How We Claude Code" workshop, under `how-we-claude-code/phase-3-verify`, and is published as an unmaintained sample that takes no contributions.